**How many tokens one generated document uses on average**

To express a pipeline's token usage per file, divide the combined input and output tokens by the number of files produced. The reporting pipeline in the Claude Cookbook's financial Skills notebook, published October 15, 2025, creates three documents with Claude's Excel, PowerPoint and PDF Skills, so its Python code uses a fixed divisor of 3 and drops any remainder through integer division. The totals come from `pipeline_tokens`, a dictionary with `input` and `output` keys filled in after each step, and the summary labels the result "Average per document".

```python
(pipeline_tokens['input'] + pipeline_tokens['output']) // 3
```